"Not found" is all that a museum's systems administrator gets back when her script reads Claude's settings for the exhibitions team's Slack channel. The `404` carries no error code, and she can't tell whether the ID or her access is at fault.

The Claude Tag API (beta, Claude Enterprise organizations only) offers a clean test: list your workspaces with the same key and headers and no filter. That request names no resource, so its status shows the cause.

* **`200`:** An ID in the failed request's path, body or query wasn't found or belongs to another organization. An Enterprise Grid workspace that isn't set up yet also returns `404`.
* **`404`:** The header `anthropic-beta: experimental-claude-tag-2026-10-21` is missing, or the API isn't enabled for the organization.
* **Any other status:** Fix that error first.

If the failed request was setting up a channel, she should check the channel setup conditions before anything else.